# Streaming Events in Deal Desk

Deal Desk, Anthropic's workshop sample for the Claude Managed Agents API in the anthropics/cwc-workshops repository, streams every event from its agent team to a chat interface. Its finished reference app, `solution/`, does this with server-sent events (SSE), a format in which a server pushes a continuing stream of messages to the browser.

At the session level, the route `app/api/stream/[id]/route.ts` combines two Managed Agents calls, `sessions.events.list` and `events.stream`, and delivers the result to the UI as SSE. A helper file, `lib/sse.ts`, supplies three supporting pieces: the SSE encoder, deduplication, and an error-event bridge.

The app's coordinator agent delegates to research sub-agents, and the UI lets a user tab into each sub-agent's thread. Two routes serve that view. The first, `app/api/session/[id]/threads/route.ts`, calls `threads.list` to list the sub-agent threads for the tab row. The second, `app/api/stream/[id]/thread/[threadId]/route.ts`, streams one thread's `threads.events.*` as SSE. Its path carries a `[threadId]` segment in addition to the `[id]` segment used by the session stream.

Events still have to become something a person can read. That job belongs to `lib/chat.ts`, a reducer that turns Managed Agents events into chat messages. Separately, `lib/anthropic.ts` holds the Anthropic client and looks up IDs from `.env`, the file into which the workshop's provisioning scripts in `bin/` write IDs.